A university research computing engineer gets a puzzling report: Claude Code fails even though the server claims success. The exact text is `API returned an empty or malformed response (HTTP 200)`. The lab's Claude Code traffic passes through an LLM gateway, a proxy the university runs in front of the model provider.

This error means the gateway, or an intermediate proxy along the way, returned something that isn't an API response, often an HTML error page or a login page. The engineer should send a curl test request to the gateway and look at what comes back. The repair belongs on the gateway side: fix the route that answers with something other than a Claude API response.